**Connect tokens** and **Setup tokens** are the two token lists on a Claude Enterprise MCP tunnel's page in claude.ai. An Owner or Primary Owner reaches that page from **Organization settings > Tunnels** (https://claude.ai/admin-settings/tunnels). When the tunnel is being removed, the Owner goes through both lists, opens the three-dot menu of each token and selects **Revoke**. This comes before the tunnel is archived, since the archive action does not revoke tokens on its own.